One quality score for the whole product is what the head of a regional newspaper's tech team asked for. The product uses Claude to tag articles by topic, to write two-line digests, and to run a research agent that calls search tools.

An eval is a set of input examples, a way to run the app on each, and a way to grade the outputs. For a Claude-powered app, one eval should cover one flow, meaning one use-case or feature, and should not try to be a grand unified benchmark. The tagger is a classifier, the digest writer is a summarizer, and the research agent is an agent loop. Each needs different inputs and different grading.

The developer therefore asks which feature needs a number first. If the answer is the digests, this eval contains only digest cases and a grading method suited to digests.